Internal knowledge libraries, training material, process documentation, and the synthesis and sharing of research make up the knowledge management work that TRY does with AI. Technical staff at the Norwegian communications group also use it to debug and optimize code, create technical documentation, write UX (user experience) text, and produce data analysis and visualization narratives. According to Anthropic's case study, the product TRY uses for all of this is Claude Enterprise.